**The last block has partial input and never closes**

You received some parameters of a strict tool call (`strict: true`) from a Claude API stream, then no more input and no further blocks. The stream finished with an `error` event, with an early stop like `max_tokens`, or with `stop_reason: "schema_enforcement_failed"`. That combination describes an unfinished call, and executing it is unsafe. The sign to check for in your event log is the missing `content_block_stop`: without it, the `tool_use` block is still open and its input is truncated.